`ANTHROPIC_ENVIRONMENT_ID` and `ANTHROPIC_ENVIRONMENT_KEY` are variables that you set on the worker host for self-hosted Claude Managed Agents (beta). The `ant` CLI worker reads them for its `--environment-id` flag, which names the environment to poll for work, and its `--environment-key` flag, which authenticates the worker with that environment. With both exported, the command line needs neither flag:

```bash
export ANTHROPIC_ENVIRONMENT_ID="<your environment ID>"
export ANTHROPIC_ENVIRONMENT_KEY="<your environment key>"
ant beta:worker poll
```